A graduate student named Tomás wrote a patch for a Model Context Protocol (MCP) reference server by hand, then had an AI assistant draft the comments that explain each function. At the bottom of his pull request he typed "AI was used" and considered the matter settled.

That line falls short of the MCP project's AI Contribution Policy. A disclosure has to say that AI assisted and also to what extent. The policy's own illustration of extent is the difference between documentation comments and code generation. Tomás should therefore rewrite the note to say that AI drafted the documentation comments while he wrote the code himself. Had the assistant generated the code, his note would need to say that. Only trivial changes, such as spacing or typo fixes, can go without a disclosure.